**Ultrareview: the cloud tier of `/code-review` in Claude Code**

The `/code-review` command in Claude Code looks for correctness bugs in your branch's changes and normally runs in your own session. Adding the `ultra` argument escalates to ultrareview, a deeper review that runs in the cloud. One of ultrareview's requirements is that you are authenticated with a claude.ai account.

Ultrareview defines its own scope, which differs from the local review's. It compares your current branch against the repository's default branch, and it also includes the uncommitted and staged changes in your working tree. Files that are named like credentials or keys, such as `.env` and `*.tfvars` files, are a special case. When they have uncommitted changes, Claude Code handles them under the rules for uploading a local repository to a cloud session.

The default branch is not always the right comparison point. A team that merges features into `develop` can name that branch as the base:

```text
/code-review ultra develop
```

Claude Code reads a single word after `ultra` as a base branch or a pull request number. Longer text that names neither becomes a note attached to the review.

The `--fix` flag closes the loop between the cloud and your working tree:

```text
/code-review ultra --fix
```

This command works in two stages. Ultrareview first runs in the cloud. When its findings come back to your session, Claude is asked to apply them to your working tree.